**Keeping html-plan mockups readable on a phone**

A mockup in an html-plan page is scaled down to its column, and it should remain legible on a phone screen. For that reason the html-plan blocks reference tells authors to depict only the smallest piece of interface that carries the idea, such as a single row, menu or card. The `doc-mock` element for it uses `frame="none"` and a `w` of at most 480. An entire window serves purely as an overview, and a `doc-mock` meant that way is flagged with `thumbnail`.

```html
<doc-mock thumbnail …><template>…</template></doc-mock>
```